# How to find and install your first Claude Code plugin

A plugin bundles skills, agents, hooks, MCP servers or other components into one directory that Claude Code installs as a unit. These steps take you from a fresh setup to an installed plugin.

1. **Start an interactive terminal session.** The first time you do so, Claude Code adds Anthropic's official marketplace, a catalog of plugins, without any action from you. The exception is a machine where a managed policy blocks it.

2. **Look at what is on offer.** Run `/plugin` in the session and open the **Discover** tab. If you would rather look in a web browser, claude.com/marketplace/plugins also shows what the official marketplace lists.

3. **Review the plugin before installing it.** An installed plugin can run code with your user privileges. Coming from the official marketplace does not change that, and the same holds for community and third-party marketplaces.

4. **Decide who the plugin is for.** Claude Code offers three install scopes. User scope turns the plugin on for you across every project on this computer. Project scope turns it on for everyone who works in the repository. Local scope turns it on for you alone, and only in that one repository.

5. **Install it.** You can install from the **Discover** tab. Plugins from an added marketplace are installed by name, for example `commit-commands@claude-plugins-official`. Claude Code then loads the plugin's components, which happens at startup or when you reload plugins.

For any other marketplace, adding it is a one-time step. Once it is added, you install further plugins from it by name without adding it again.